**How do I let teammates run my Claude Code prompt without copy-pasting it?**

Save it as a skill. In Claude Code, a working prompt saved as a skill becomes something anyone on your team can run as a `/command`, meaning they type a slash and the command name instead of the full text.

Claude Code can build the skill for you. This example turns a recurring task into a command called `/precommit`:

```text
create a /precommit skill for this project that runs the linter and tests, then drafts a commit message
```

Change the name and the steps to match your own task. The time to do this is once the prompt has proven that it works for your project.